**Do the version dates have to agree?**

An exact match is not required between the date suffix on the code execution tool and the one on a custom tool's caller value. In programmatic tool calling on the Claude API, where Claude's scripts call your tools, a request can declare this:

```json
{"type": "code_execution_20260120", "name": "code_execution"}
```

A tool in that request may list `"code_execution_20260521"` as its caller, and the reverse pairing works too. Either tool version satisfies either string, because both are accepted values of `allowed_callers`.